A client is sure to ask Aisha how the portfolio did against its yardstick. Her platform shows a believable comparison figure, but she can't tell whether it is the one assigned to this family.

The pre-meeting skill of Anthropic's Claude for Financial Advisors plugin warns about exactly this. A portfolio platform's benchmark fields can return a plausible return for an asset-class index rather than the household's assigned benchmark, "a real figure answering a different question."

The skill has Claude present a benchmark return as the household's only when the data ties it to that household or account. A performance report that states the household's benchmark makes that tie. A bare benchmark field returned for a position or an index does not. Otherwise, the prep doc names what the return is measured against or marks the comparison "— pending assigned benchmark".